The `oss-review` skill in Anthropic's `ip-legal` plugin (claude-for-legal repository) checks open source license compliance and flags non-OSI source-available licenses, where OSI stands for the Open Source Initiative. It names five examples: SSPL, BUSL, Commons Clause, Elastic License and fair-source. Of these licenses the skill states plainly that "these are not open source," and it tells Claude to flag them during a review.